A mobile developer starts a background task in her app's repository, and Claude Code opens in a different folder altogether. Her company's start-up script enters a sandbox first, and that sandbox resets the working directory.

Claude Code works in whichever directory it starts in, so a launcher set through `CLAUDE_CODE_PROCESS_WRAPPER` (v2.1.208 or later, ignored on Windows) has to call `exec` from the directory where the launcher itself began. Changing directory along the way can put a session in the wrong project.

Entering a namespace or sandbox is still allowed. When it resets the working directory, the script changes back to the starting directory inside the sandbox, before the `exec`. When it resets the environment, the script re-exports the inherited environment there verbatim. She can pass both requirements to the team that maintains the script.